**I assumed quiet hours in Claude block the app completely during the times I pick. Is that right?**

No, they don't block access. Quiet hours are time windows that you have set aside for something other than Claude, and what they add during those windows is light friction. If you open Claude in one of them, you see a reminder that you reserved this time, and you can always continue past it. Someone who keeps evenings free for family, for example, would get that prompt in the evening and could still use Claude if needed. Quiet hours are an optional setting, in beta on Free, Pro, Max, and Ultra plans.